# Troubleshooting: skills are missing in claude.ai or the Claude desktop app

**Symptom:** You want to use skills, the directories of instructions, scripts, and resources that Claude loads for specific tasks, but you can't find them.

## Check that you're looking in the right place

In claude.ai, your skills list is at claude.ai/customize/skills/yours. In the desktop app, select **Customize** in the sidebar and then **Skills**. If the sidebar shows **Plugins** instead, select that.

## Check code execution

Free, Pro, Max, Ultra, Team, and Enterprise plans all include skills. Because skills run in Claude's code sandbox, **Code execution and file creation** has to be on. Who controls that setting depends on the plan.

| Plan | What must be on | Who turns it on, and where |
|---|---|---|
| Free, Pro, Max, Ultra | **Code execution and file creation** | You, under **Settings > Capabilities** |
| Team, Enterprise | **Cloud code execution and file creation**, plus the switch for plugins and skills | An Owner, under **Policy** in **Organization settings** |

On Free, Pro, Max, or Ultra, the setting under **Settings > Capabilities** can also be named **Create and edit files**, so look for either label.

On Team or Enterprise, both organization settings are required. Ask an Owner to turn on the two of them.

## Check custom roles on Enterprise

An Enterprise plan adds one more condition for people who have custom roles. At least one of your custom roles must also include **Code execution and file creation**, in addition to the two organization settings.